**Planning a coupon for my Etsy shop. Which skill tells me what it does to profit?**

Use `check-sale-profit`, one of the skills in the Sale & Profit Check for Etsy plugin from the Claude marketplace. It checks what an Etsy sale or discount does to profit, after Etsy fees and costs have been subtracted. The check works for a single listing or for many listings at once. The skill is meant to be used before a seller runs the promotion, whether that is an ordinary sale, a Black Friday offer or a coupon like yours, so run it while the discount is still a plan.